One approval is all a customer gives when linking their Claude organization to a product so that the organization pays for the product's Claude usage. From that point, the organization stays tied to the developer's OAuth app, and either side, customer or developer, can end the tie. Linked billing, a feature of the Claude Platform OAuth beta, calls this lasting tie a connection.